**Background tasks that stop after a sign-in in VS Code**

Background tasks in Claude Code for VS Code can stop when open chats restart, and a notice lists the stopped tasks by name. The trigger is a sign-in to an organization managed in Anthropic's Enterprise Admin Console. Chats stopped waiting for background tasks in this situation on December 3, 2026, with the release of Claude Code 2.1.336.